**Q: A colleague gets 300K-token outputs from Claude Sonnet 5.5. Surely the newer Claude Sonnet 5.6 can do that too?**

It can't. The 300K ceiling comes from extended output, a beta that raises the output limit in batches, and it isn't available for Claude Sonnet 5.6, which stays at 128K tokens.

The beta reaches 300K tokens in batches on Claude Opus 5.5, 5, 4.8, 4.7 and 4.6, on Claude Sonnet 5.5, 5 and 4.6, and on Claude Haiku 5.5. Those models otherwise top out at 128K.

Besides Sonnet 5.6, the beta is unavailable for Claude Mythos Preview and Claude Opus 5.6 (128K each) and for Claude Opus 4.5 and Claude Haiku 4.5 (64K each).